**GitHub integration versus Claude Code**

The GitHub integration in Claude is for reading. It lets Claude look at repository content that you add to a conversation or project and answer development questions about it. Editing code, running commands, and opening pull requests in your repository fall outside what it does. Those tasks belong to a different Anthropic product, Claude Code, which is the one to use when you want Claude to take such actions.